Teams that reach Claude Models on Google Cloud (Anthropic managed) with Workload Identity Federation or service account impersonation set these up the same way as for other Google Cloud APIs. A service account key file is another choice. Because the SDK client has no environment variable of its own for the credential, the file's path goes in the variable that belongs to Application Default Credentials (ADC): `GOOGLE_APPLICATION_CREDENTIALS`.